Returning from two weeks of leave, a hospital training coordinator cannot remember the title of the document she was editing before she left. She knows she opened it recently and may have starred it, but a keyword search is hard when she cannot recall the words.

If the document is in Notion, the Notion connector from the Claude marketplace includes tools that list pages by category. There are four: notion-list-recent-pages, notion-list-favorite-pages, notion-list-shared-pages and notion-list-private-pages. Their names point to recent, favorite, shared and private pages. For the coordinator, the recent and favorite lists are the natural places to start when she asks Claude to help find her document. The same connector also lists notion-search for when she does remember a keyword.